**Glossary: terms for keeping a Claude prompt cache warm**

**Cached prefix.** The rendered bytes of `tools`, `system` and `messages`, up to a `cache_control` breakpoint, that the Claude API can reuse across requests.

**TTL (time to live).** How long an entry survives without being read. The default is 5 minutes, and `"ttl": "1h"` selects 1 hour.

**Start-to-start gap.** The time between the start of one request and the start of the next one sharing the prefix. It determines the TTL: 5-minute for gaps below 5 minutes, 1-hour for gaps of 5-60 minutes, and neither directly beyond an hour. In the middle band, Claude Fable 5.2, Claude Fable 5.1, Claude Mythos 5.2 and Claude Mythos 5.1 are usually better served by a keep-alive.

**Keep-alive.** On those four models, a copy of the previous request with `max_tokens: 0` and `stream` off, sent during idle time just ahead of a 5-minute entry's expiry. The timer restarts, and the bill is one inexpensive cache read with zero output tokens. It is unavailable with structured outputs (`output_config.format`) or inside Message Batches, where the 1-hour TTL applies.

**Transport option.** A setting that governs delivery of the response and is excluded from the cached prefix. Streaming is one. An app that streams every normal turn loses nothing by disabling it for a keep-alive, where `stream: true` would be rejected.

**Effective throughput.** The amount of work that fits under a rate limit. For most models on the Claude API, cache reads are left out of input-token rate limits, with Haiku 3.5 as the documented exception. Preserving an entry across an idle gap can thus raise throughput as well as reduce cost.